**Trying out the Claude Security GitHub Action**

The Claude Security GitHub Action, which runs the Claude Security plugin for Claude Code on pull requests, can be tried by opening a pull request, not a draft, that adds the workflow file. To see a finding fail the check, add an obvious flaw, such as a shell command built from a request parameter, to code that the product runs. A flaw in unused code can go unreported. Keep the flaw out of preview deployments, and remove it before merging.